The developer of a film-shoot scheduling assistant assumes that, to have two calls compared, she must upload the old request body next to the new one. Cache diagnostics on the Claude API needs only a response `id`, because the API does the bookkeeping in three steps.

First, for each request that includes the `diagnostics` object, it stores a lightweight fingerprint (hashes and token-count estimates) keyed by the response `id`. Second, when the next request names that `id` in `diagnostics.previous_message_id`, it rebuilds a fingerprint for the new request. Third, it compares the new fingerprint with the stored one.

The result arrives as a `diagnostics` object on the response, describing the first point of divergence. Requests that omit the object leave no fingerprint, so her scheduler includes it on every turn. The feature is also stable on Claude Models on Google Cloud (Anthropic managed), and `claude-opus-5` is among its supported models.